To follow a particular Zoom meeting's events over a WebSocket, an application first fetches that meeting's details with `GET /meetings/{meetingId}`. It then opens a connection to `wss://ws.zoom.us/ws?subscriptionId=...`, authenticating with an access token from Server-to-Server (S2S) OAuth. Finally it takes in events and has its message handler filter them by meeting ID. The `zoom-rest-api` skill covers the first step and the `zoom-websockets` skill covers the connection. The Zoom plugin for Claude describes this three-step sequence as the runtime phase of its REST API + WebSockets pattern.